**If I think of something while Claude Code is mid-task, will typing it and hitting Enter break what Claude is doing?**

It won't interrupt anything. When you type a message and press `Enter` while Claude is working, Claude Code queues the message and lets the current turn continue. Queued entries are listed in the conversation until Claude Code sends them, so you can see what's waiting.

Queueing isn't limited to plain messages. You can queue `!` shell commands, such as `! git status`, and most commands in the same way. The exception is the set of commands that Claude Code runs as soon as you send them, with `/status` being one example.